**Two hundred sensors, two hundred trips to the model**

A greenhouse monitoring agent has a tool that reads one sensor. To find the beds that are too dry, Claude requests a reading, receives it, and requests the next, so a full sweep means a model round trip for every sensor. The operator notices that a simple loop would express the same job.

Programmatic tool calling on Claude Platform allows that loop. Claude calls your tools from code that runs in the code execution container, instead of making one model round trip for each call. For the greenhouse, Claude's code can iterate over the sensor list and invoke the reading tool from within that code. The tool is still the developer's own. What changes is where the calls originate: from code in the container rather than from a separate model turn each time.